**What Create Invite returns on success**

Create Invite, the Claude API endpoint at POST `/v1/organizations/invites`, answers a successful call with HTTP status 200 and an invite object. That object has ten fields: `id`, `accepted_at`, `created_by`, `email`, `expires_at`, `invited_at`, `rbac_group_ids`, `role`, `status` and `type`. Two of them can be null: `accepted_at`, which holds the acceptance time or null, and `created_by`, which is null if the sender isn't recorded. `rbac_group_ids` is `[]` when the invite records no RBAC groups.